**How do I switch Inference hooks shadow mode on, confirm it's active, and get out again?**

Shadow mode lets your AI security server return verdicts on live Claude Enterprise traffic without a deny blocking the request. On the Inference hooks settings page in claude.ai, find **Failure handling** and set **Mode** to **Shadow mode**. Next, turn on **Enforce verdicts**. That second step is required, because with it off your server is never contacted.

You'll know shadow mode is running when the page displays the **Shadow mode — not blocking** badge.

To exit, change **Mode** to **Allow the request** or **Block the request**. Once enforcement is on, denies block requests again. Configuring Inference hooks needs the `organization:manage` permission, held only by the Owner and Primary owner roles.